# Where a Claude Tag Channel's Settings Come From

The Anthropic Terraform provider, which is in public beta, includes a data source named `anthropic_beta_claude_tag_slack_channel`. It reads one Slack channel that has been set up for Claude Tag. Two of its read-only attributes work as a pair: `settings` holds the values, and `sources` names, for each setting, the settings level that the value comes from. With `include_inherited` set to `true`, `settings` holds what applies in the channel once the levels above it are taken into account. Otherwise it holds what the channel itself stores.

For the channel's `model` value, the origin is reported in `sources.model`. For its `reply_mode` value, the origin is reported in `sources.reply_mode`. Both are read-only, and both contain six nested attributes, one for each level:

1. `default`
2. `slack_channel`
3. `slack_default`
4. `slack_grid_channel`
5. `slack_parent_channel`
6. `slack_workspace`

This structure needs to be learned only once. The nested schema of `sources.model` matches that of `sources.reply_mode` exactly, and `sources.guest_policy` and `sources.instructions` use the same one.

The six levels fall into two groups. Neither `default` nor `slack_default` lists any attribute of its own, so there is no identifier to read inside them. Each of the remaining four identifies a channel or a workspace. The workspace level is a simple case: `sources.model.slack_workspace` and `sources.reply_mode.slack_workspace` each hold one read-only string, `slack_workspace_id`, which is the workspace's identifier and starts with `slws_`.